Enterprise Frontier Safeguards (EFS), a beta program from Anthropic, is limited to an organization's internal use. There is an exception: Anthropic can approve a company to offer EFS to its customers. A company preparing an application in the Verification Portal, Anthropic's site for applying to programs, should check this limit before it submits.